**After I hand a bug to engineering, I figure there's no reason to message the customer until there's actual news. Is that how the customer-escalation skill sees it?**

No. The customer-escalation skill in Anthropic's customer-support plugin says "Don't escalate and forget" and keeps ownership of the customer relationship with support. That includes updating the customer even with no new information, for example: "We're still investigating — here's what we know so far". Support also checks progress with the receiving team, adjusts severity if the situation gets better or worse, and documents all updates in the ticket for an audit trail. On resolution, support closes the loop by confirming with the customer, updating internal tracking and capturing learnings.